A beekeeping advisor has spent the morning on hive health with a keeper who now wants help labeling and selling honey. The developer needs different instructions and tools but wants the history carried along.

The chat lives in a message thread, a beta feature (header `message-threads-2026-08-12`), where `system`, `tools`, and fixed fields are locked once there is a response. A fork gets around this because its first turn is a new create request. With the Python SDK helper, the update has to come before that turn:

```python
sales = thread.fork()
sales.update(...)  # new values, before the fork's first turn
```

One exception matters. A fork keeps the thinking blocks from earlier replies. If the advisor runs on a model with preserved thinking and the change is to `system` or `tools`, the developer starts a new thread from `thread.params` instead and leaves the thinking blocks out.